**Q: I've run a few software rollouts and I'm wary of webinars that are all product demos. Did the Box and Anthropic one on AI agents list anything about actually putting agents into production?**

It did. The stated topics of "AI agents in the Enterprise," the webinar from Anthropic and Box, included real-world implementation strategies and lessons learned, as well as best practices for enterprise deployment. Another listed topic was broader: how AI agents have evolved and what impact they have on business. Demos were part of the session too, including a live demonstration of Claude Code, but the stated plan was to combine them with practical leadership lessons on driving real-world impact with AI agents.